The Atlassian connector in the Claude marketplace lists three tools for Teamwork Graph, the Atlassian foundation that its Rovo MCP Server leverages:

- `getTeamworkGraphContext`
- `getTeamworkGraphObject`
- `addTeamworkGraphContext`

Two more entries appear on the same tool list. One is a tool named simply `search`, and the other is `getLoomVideo`, the listed tool for Loom.